Who operates the agent loop when a team builds an agent on Claude Platform? With the hosted option, Anthropic does, and it also runs the sandbox and the infrastructure underneath. The team's job narrows to defining the agent: which model it uses, what its system prompt says, and which tools and skills it has. That hosted option is Claude Managed Agents. A team that prefers to execute tools on its own worker can pick a `self_hosted` environment for that part.